**Q: If S&P's tools return no business-unit revenue for a company, the equity research tear sheet just leaves that part out, correct?**

A: Correct. In the S&P Global plugin's tear-sheet skill, in the anthropics/financial-services repository, the equity research template says to skip Revenue & Segment Breakdown entirely when segment data is unavailable from the tools, and not to include a blank or placeholder table. When the data is available, it appears as a compact table with four columns: Segment, Revenue ($M), % of Total and YoY Growth. No qualitative paragraph accompanies it, which keeps the one-pager compact. The skill calls the table essential context for equity research, because analysts need to see which business lines are driving growth.